**Building a cost spreadsheet for Claude API calls that think**

*My spreadsheet has columns for input price and output price per model. Do I need a third column before we enable thinking?*

Two columns are enough. Thinking, the reasoning Claude does before it answers, carries no price of its own on the Claude API, so the model's normal token prices cover it. What matters is which column each token goes in. Tokens that Claude spends thinking on the current request belong under output, and they belong there even when the response doesn't show them. Thinking blocks from previous turns that remain in the context belong under input, because they are part of what the model reads.